Input tokens alone understate the size of the next request, since Claude's answer is sent back with it. A Python chat loop can add the two usage figures from the latest response:

```python
conversation_tokens = response.usage.input_tokens + response.usage.output_tokens
```

When that sum passes the chosen limit and at least one more turn is coming, the loop requests a summary through on-demand compaction, the Claude API beta under `compact-2026-09-04`. Production code sets the limit close to its actual input budget. Anthropic's sample uses a deliberately small 2,000 tokens and names the constant `COMPACT_AT_TOKENS`.